Kristy Crabtree, global lead of technology for programs at the International Rescue Committee (IRC), describes herself as an AI skeptic. In Anthropic's customer Q&A about the IRC's use of Claude, she said that she is excited about new technology but starts from a place of caution. "My approach to any of these tools is, 'Prove it to me,'" she said. What convinced her was seeing the actual impact on the IRC's work for herself.